**A model for bounded, clearly defined business tasks**

An insurance company runs an internal assistant that handles one defined job at a time: sort an incoming claim, draft a reply, or fix a small bug in a reporting script. The developer doesn't need a model aimed at very long autonomous runs and wants a lower per-token price.

Claude Sonnet 5.6, released on December 21, 2026, targets this profile: it is built for well-scoped coding, agent, and enterprise workloads. Its model ID is `claude-sonnet-5-6`.

Input costs $2 USD per MTok (million tokens) and output costs $10 USD per MTok. Both figures are half the rates of Claude Opus 5.6, which launched the same day at $4 and $20 for long-running agentic coding and knowledge work. A month with 50 MTok in and 5 MTok out on Claude Sonnet 5.6 comes to $150 USD at these rates.